The finance lead at a tutoring marketplace knows to the dollar what Claude cost last month and asks how much that is per graded essay. Anthropic's usage and cost reports answer half of the question. In the `/claude-api cost-optimize` workflow they supply the dollars for a free baseline, one computed from history with no new Claude API spend. The denominator, the number of completed tasks, must come from the developer or from the application's own logs. Here the engineer counts graded essays in the product's logs and divides the reported spend by that count. If grading shares its spend with another workload, such as a nightly job, the figure is worked out per traffic class, since a blended number means nothing.